An on-call engineer for a logistics dashboard notices the same sentence in two alerts with different status codes. Both come from code calling the Claude API in a Claude Managed Agents cloud sandbox with `limited` networking (beta, header `managed-agents-2026-04-01`). Each message starts with:

```
Requests sent from a sandbox with restricted network access are not allowed to use this endpoint.
```

The status tells the cases apart. With 403, the request tried to create or update a vault or a vault credential. With 400, it was one of the restricted calls that fail with 400, other than redeeming a fallback credit or validating an `mcp_oauth` credential, which each have their own message. An alert rule should therefore match on status and text together. In both cases the fix is to move the call out of the sandbox.